# Choosing the URL and credentials for Create User Profile

Create User Profile (`POST /v1/user_profiles`, one of the Claude API's beta endpoints) registers a platform's end customer. It can be called in three places, and the place decides the URL and the authentication.

**If you use the direct Claude API,** POST to `https://api.anthropic.com/v1/user_profiles` and authenticate with an Anthropic API key as a bearer token:

```bash
-H "Authorization: Bearer $ANTHROPIC_API_KEY"
```

**If you use Claude Platform on AWS,** POST to `https://aws-external-anthropic.$AWS_REGION.api.aws/v1/user_profiles`. The curl call is signed with AWS SigV4 (AWS Signature Version 4) in place of a bearer API key, and the documented example also names the workspace:

```bash
--aws-sigv4 "aws:amz:$AWS_REGION:aws-external-anthropic" \
--user "$AWS_ACCESS_KEY_ID:$AWS_SECRET_ACCESS_KEY" \
-H "x-amz-security-token: $AWS_SESSION_TOKEN" \
-H "anthropic-workspace-id: $ANTHROPIC_AWS_WORKSPACE_ID"
```

**If you use Google Cloud (Anthropic managed),** the project is part of the path: `https://claude.googleapis.com/v1/projects/$ANTHROPIC_GOOGLE_CLOUD_PROJECT/locations/global/claudeOrganization/invoke/v1/user_profiles`. The `Authorization` header is again a bearer header, but it holds a Google access token and not an Anthropic API key:

```bash
-H "Authorization: Bearer $(gcloud auth application-default print-access-token)"
```

**What does not depend on the choice.** The documented curl examples for all three send the same JSON body with `-d`, along with these two headers:

```bash
-H 'Content-Type: application/json' \
-H 'anthropic-version: 2026-10-21'
```

None of the three examples includes an `anthropic-beta` header. A script written for one of these platforms therefore moves to another by swapping the URL and the authentication options while the payload and the version header stay as they are.